**Q: Apart from running queries, which lookup tools does the old Dynatrace MCP Server expose for things like problems or Kubernetes?**

The Dynatrace MCP Server, a plugin in the Claude marketplace that is deprecated and no longer maintained, includes six tools of this kind for looking up environment and observability data:

- `get_environment_info`
- `list_problems`
- `list_vulnerabilities`
- `list_exceptions`
- `find_entity_by_name`
- `get_kubernetes_events`

For the two cases you mention, the relevant names are `list_problems` and `get_kubernetes_events`. Problems and vulnerabilities are also two of the four data types in the plugin's description, alongside logs and metrics. Because of the deprecation, the listing points local developers to Dynatrace-for-AI + dtctl and agent-to-agent users to the Dynatrace Remote MCP Server.